To have meeting participants see videos in the host's order, the Zoom plugin's Meeting SDK example takes three steps on the video controller, `IMeetingVideoController`. It checks whether the feature is supported, turns following on by passing `true`, and then reads back the current state as a boolean. The check is `IsSupportFollowHostVideoOrder()`, the read-back is `IsFollowHostVideoOrderOn()`, and the call that switches following on is `EnableFollowHostVideoOrder(true)`.

```cpp
// Check if feature is supported
if (videoCtrl->IsSupportFollowHostVideoOrder()) {
    // Enable following host's video order
    videoCtrl->EnableFollowHostVideoOrder(true);

    // Check if currently following
    bool isFollowing = videoCtrl->IsFollowHostVideoOrderOn();
}
```